Aisha's editor plugin talks to servers written by many teams. It always assumes the newest protocol revision, and when a server turns out not to speak it, the plugin guesses older ones by trial and error.

Model Context Protocol (MCP) version 2026-07-28 offers a direct answer. When her plugin sends a `server/discover` request, the returned `DiscoverResult` contains `supportedVersions`, a required array of strings naming the MCP protocol versions the server supports:

```json
"supportedVersions": ["2026-07-28"]
```

The client should choose a version from this list and use it in subsequent requests. Aisha's plugin can compare the array with the versions it implements and pick an entry that appears in both. Calling `server/discover` remains optional for clients, since version negotiation can also happen inline through per-request `_meta`.